The fast decision tree in the Zoom plugin's Meeting SDK Electron runbook, from Anthropic's knowledge-work-plugins repository, ends with a branch for "Random event behavior." It names two causes, both involving event listeners: they were attached multiple times, or they were detached too early. Elsewhere the runbook places handler registration alongside SDK initialization and listener removal at component or app teardown.